**We're choosing between Anthropic managed and Google managed on Google Cloud, and we want to offer Enterprise Frontier Safeguards with Claude Sonnet 5.6. Does the choice matter?**

It decides the question. Claude Models on Google Cloud (Anthropic managed) supports Enterprise Frontier Safeguards (EFS) for customer traffic on select Fable, Opus, Sonnet and Haiku models, and Claude Sonnet 5.6 is one of them. Claude Models on Google Cloud (Google managed) supports only Claude Fable 5.2, 5.1 and 5.

For Sonnet 5.6, choose the Anthropic managed offering. If you planned to use one of those three Fable models, either offering would cover it. Both provide EFS, which keeps eligible customers' safety data in a bucket that you or they hold, in beta through the Messages API.